A chess coaching app decides on every turn how much Claude should reason, giving tricky positions a larger allowance and easy ones none. The developer notices that the long game history stops being read cheaply whenever the allowance shifts.

The allowance is part of the thinking configuration, which consists of the mode and, in extended mode, `budget_tokens`. The Claude API renders this configuration into the prompt, so with prompt caching, changing it always invalidates cached message blocks. The effect on the other two cache levels is model-specific: the tools and system caches are also invalidated on models that render the configuration ahead of them. To keep reading the game history from the cache, the app should use the same thinking mode, and the same `budget_tokens` value in extended mode, across the requests of one conversation.